Keeping the no-thinking behavior of Opus 4.7 or Opus 4.8 after moving to Claude Opus 5 requires adding something to the Claude API request. On the two earlier models, leaving out the `thinking` parameter meant no thinking, but Opus 5 reads its absence as adaptive thinking. One limit applies to the fix: if `output_config.effort` is `xhigh` or `max`, the request fails with a 400, so effort has to be `high` or lower. The value to add is `thinking={"type": "disabled"}`.